**The Zite plugin for Claude: an overview**

Zite is one of the plugins listed in the Claude marketplace on claude.com. Its listing carries the tagline "Manage and query your Zite data" and offers an "Add to Claude" link.

According to that listing, the plugin helps users inspect, query, analyze and update the private data in their Zite workspace through Claude. The listing names five kinds of data that this covers: databases, tables, fields, records and aggregations.

The plugin exposes its capabilities as tools, each a named operation such as `query_records`. The Zite listing shows 19 of them. Together they span databases, tables, fields, records, aggregations and bulk record operations, meaning operations on records in bulk rather than one at a time.

Four of the 19 tools are for reading and analyzing records:

- `query_records`
- `count_records`
- `get_record`
- `aggregate_records`

These four names line up with the listing's own description. The verb "query" reappears in `query_records`, and the aggregations that the listing mentions correspond to `aggregate_records`, the only tool in the list with aggregation in its name. The other 15 tools deal with databases, with tables and fields, and with writing records.